To hand Claude text and image blocks for a tool call, a Claude Code mod (plugin code) puts `content` in its `tool.run` answer, and to finish the turn after that call it uses `isEnd`. To describe a tool as read-only, concurrency-safe, destructive or one that runs code, or to give it a search hint, when-to-use line or display title, the mod uses the traits for tools registered with `$.tool.register`. Version 2.1.333 introduced both.